**What happens in the estate-and-tax-brief skill when a subagent finds what looks like the wrong household?**

It hands the problem back. In this skill from Anthropic's Claude for Financial Advisors plugin, the `claude-for-financial-advisors:source-extract` subagent never resolves a household's identity, and that job stays with Claude and the advisor. The subagent returns `IDENTITY MISMATCH` along with the candidates it found. Claude puts those candidates to the advisor and re-dispatches that one read only after the advisor confirms which household is correct. The skill treats `IDENTITY MISMATCH` as the only return for which a re-dispatch is right, so returns such as `NOTHING FOUND`, `PARTIAL` and `NOT CONNECTED` are never sent out again.